When a company acquires assets under leases or issues stock to pay for an acquisition, the transaction is a non-cash investing or financing activity, and it gets its own separate disclosure. Two cash amounts also have to be reported, on the face of the cash flow statement or in its notes: income taxes paid and interest paid. Both requirements appear under ASC 230 / IAS 7 in the GAAP presentation notes of `financial-statements`, a skill in the finance plugin of Anthropic's knowledge-work-plugins GitHub repository.